`kms:EncryptionContext:anthropic:org_uuid` is the condition key on the encrypt and decrypt statement of the AWS KMS key policy for Claude customer-managed encryption keys (CMEK). It appears under `StringEquals`:

```json
"Condition": {
  "StringEquals": {
    "kms:EncryptionContext:anthropic:org_uuid": ["<ORGANIZATION_UUID>"]
  }
}
```

Replace `<ORGANIZATION_UUID>` with the Anthropic organization ID, which is the UUID without the `org_` prefix. The condition has to stay in the policy, because key verification in Claude fails without it.